During a design review for a museum audio-guide backend, the tech lead struck out the plan to call Claude with short-lived tokens. The only sample she had seen fetched a JWT-SVID, the signed token of the SPIFFE workload identity standard, and the museum has no SPIFFE deployment. It has an Okta tenant and a Kubernetes cluster that its staff operate.

The plan can go back in. Workload Identity Federation (WIF), the Claude Platform feature that authenticates workloads to the Claude API with short-lived identity tokens from an organization's own identity provider, is not tied to SPIFFE. SPIFFE is one identity source among several. WIF also accepts Okta service application identities and the projected service account tokens of self-managed Kubernetes clusters.

Both of the museum's systems therefore qualify. The guide backend can federate as an Okta service application, or its pods can use the cluster's native projected tokens without SPIRE.